**Q: What goes in the body when adding a project tag value, and are "Research" and "research" treated as the same thing?**

The body of the Claude Admin API's Add Project Tag Value request has a single parameter, `value`, a string between 1 and 256 characters long:

```json
{
  "value": "Research"
}
```

The two spellings are different values. A project tag value is unique within its tag key and is matched exactly, letter case included, so `research` does not match an existing `Research`. Keep your casing consistent if you want one entry. The endpoint is in beta for eligible Claude Enterprise organizations and requires the header `anthropic-beta: ce-project-tags-2026-10-09`.